"Routing with no matching part" is the name the `data-consolidate` skill in Claude for Manufacturing gives, under Class 1 (orphan record), to a routing whose part number no normalization rung matches to the item master. A routing is a list of operations, and a rung is one step in the skill's key normalization ladder. The part was either renamed, retired or never set up in the item master. The skill reports the routing with its operations, applies no automatic fix, and never uses it to quote a part it merely looks like.